A retailer's pricing team connects its product-description generator to the Claude API through the company Okta. To get moving, the developer wrote an access rule that names the Okta server and the audience but no particular app. A dozen other teams register their apps on that same server.

The rule is much wider than he intended. In Workload Identity Federation, a federation rule decides which Okta JWTs may be exchanged for an Anthropic access token. Service apps under one Okta authorization server all share the same issuer, so the issuer cannot tell them apart. A rule that omits `subject_prefix` matches every service app on that server, and any team able to register one there could obtain a federated Anthropic token.

He should add `subject_prefix` to the rule's `match` block, set to his app's Client ID, which Okta puts in the `sub` claim for `client_credentials` tokens.